Gareth manages the product backlog for an invoicing tool, and his team has proposed a custom in-chat interface for every action on their MCP server. He needs a rule for deciding which proposals deserve the effort.

Anthropic's `build-mcp-app` skill advises adding a widget, an interactive component rendered inline in chat, only when one of five signals is present. A form fits when a tool needs structured input that Claude can't reliably infer. A picker or table fits when the user must choose from a list that Claude can't rank, such as files, contacts or records. A confirm dialog fits destructive or billable actions. A display widget fits spatial or visual output: charts, maps, diffs, previews. Progress or live status fits a long-running job that the user wants to watch.

If none apply, Gareth should skip the widget, because text is faster to build and faster for the user.